Wanting extra protection against a second refusal, the developer of a restaurant menu-planning tool sets `fallbacks` on a retry that also carries the token from the first refusal. The Claude API rejects it with a 400 `invalid_request_error`:

```text
fallback_credit_token: cannot be combined with `fallbacks`
```

The token comes from fallback credit, a beta enabled with the `fallback-credit-2026-07-01` header. Sent with a retry on a permitted fallback model, it credits the part of the request that the first model read from its cache. A retry that includes the token isn't allowed to set `fallbacks` as well. Removing `fallbacks` from the retry resolves the error, and the token can stay. The corrected request needs to go out within 5 minutes, since the token expires after that.